Rent may be entered in QuickBooks as a one-off vendor bill every month, with no "recurring" label attached. A forecast that collects only items labeled "recurring" would miss it, and the problem arises because many small and medium businesses are inconsistent about tagging fixed costs. This warning is one of the known edge cases in `gotchas.md`, which accompanies the cash-flow-snapshot skill in Anthropic's Small Business plugin.